**Nightly batch job: is pre-warming worth it?**

*Claude API pipeline, runs at 3 a.m., nobody watching. First call is always slower. Pre-warm the cache?*

No, not for latency. Pre-warming fills the prompt cache ahead of real traffic, so that the first request after a quiet spell can read the cached prefix instead of reprocessing it. That is worthwhile only where a user can see that first request. In an unattended job, nobody feels the slower opening call.

Pre-warming is also billed, so you would be paying to shorten a wait that no one experiences. Compare a live assistant whose first visitor after a lull watches an empty screen: there the first request is user-visible, and pre-warming is worth considering, with its cost listed beside the seconds saved.